Someone building a dashboard for an agent with async tools might plan one row per script and one row per call, each filled from trace data. Two kinds of row would stay empty: every script, and every call that has no event. Neither receives an OpenTelemetry span in Claude Managed Agents (beta header `managed-agents-2026-04-01`). The gaps are expected behavior and don't mean that tracing is unsupported, as OpenTelemetry spans do work in sessions that use async tools.